**From a working widget to one that matches Claude**

Suppose a widget already renders in Claude, with its UI resource registered and its `App` instance created from `@modelcontextprotocol/ext-apps`, but it still looks separate from the chat. Three changes expose the host background: no paint on the body background, a `color-scheme` declaration, and a request for a frame without a border. After that, the widget applies Claude's style variables while it runs. Those two stages, background first and variables second, are how an MCP App matches Claude's theme.